**Using a platform's global ids in a commerce agent**

Some platforms issue global ids that include `/` or `:`. These work as they are for products, listings, variants, and changes, because the generated code regards every id as an opaque string and does not alter it. For a write that the platform deduplicates, two inputs determine the idempotency key: the session id and a hash of the cart lines. Both rules apply to code produced by `/scaffold-commerce-agent` in the commerce-builder plugin, part of the anthropics/commerce-agents repository.